The Delete project endpoint of Anthropic's Compliance API, `DELETE /v1/compliance/apps/projects/{project_id}`, accepts only Claude projects that have no attached chats. Having zero chats is a requirement that must already be met when the request is sent. If chats exist on the project, the endpoint returns HTTP status 409 rather than the 200 response that confirms a deletion.